`zodOutputFormat()` in TypeScript, `Create<T>()` in C#, the beta struct schema in Go and `StructuredOutputModel` classes in PHP have one behavior in common: with each of these Claude SDK helpers, the JSON schema that comes from your type gets transformed. The helpers serve structured outputs, which make Claude's reply follow a schema. Java's `outputConfig()` is the exception among these five. The Claude Java SDK leaves the derived schema as it is and validates it locally, and that validation rejects any constraint the Claude API does not support.